A teardown script at a car-wash membership service wipes temporary credentials from Kubernetes after each deployment, and its author treats a wiped credential as a dead one.

For the setup token of a Claude Enterprise MCP tunnel, that script does only half the work. The setup token is the Owner-issued credential that lets the setup component add a certificate authority (CA) to the tunnel. Retiring it takes two actions in two places. The first removes the copy stored in the cluster:

```bash
kubectl -n mcp-tunnel delete secret tunnel-setup
```

The token itself remains valid after that command. The second action happens in claude.ai, where an Owner or Primary Owner opens the tunnel's page and revokes the token under **Setup tokens**. Until that revocation or the token's expiry, any holder can still add or revoke a CA on the tunnel, so the script's final step should be a request to the Owner.